**Glossary for the MCP Tunnel Docker Compose Install**

**MCP tunnels.** A Claude Platform feature in research preview. Access is requested at https://claude.com/form/mcp-tunnels.

**Compose install.** A reference approach that places the tunnel stack on a single host, for example a VM, as hardened containers. Teams that want availability can replicate the same configuration on several hosts.

**Hardened container.** In the reference compose file, each of the `setup`, `cloudflared` and `mcp-proxy` services uses an image pinned by SHA-256 digest and carries these lines:

```yaml
user: "65532:65532"
read_only: true
security_opt:
  - no-new-privileges:true
cap_drop:
  - ALL
```

Together they give a non-root user, a read-only filesystem, no privilege escalation and no Linux capabilities. Adapting this baseline to an organization's security requirements is the deployer's responsibility.

**Programmatic access.** The recommended way for the host to authenticate to the Tunnels API. It relies on Workload Identity Federation and needs a host with an OIDC identity provider.

**Federation rule.** The Workload Identity Federation object, with an ID of the form `fdrl_...`, that lets setup authenticate. Where it comes from depends on who creates the tunnel. A person creating the tunnel in the Claude Console turns on **Set up programmatic access** at that moment. If the setup component is going to create the tunnel, the rule is made directly on the Workload identity page at `platform.claude.com/keys/workload-identity`.

**Setup component.** The service that does the provisioning work under programmatic access. After authenticating, it fetches the tunnel token, generates a CA and a server certificate, and registers the CA with Anthropic.

**`init`.** The setup command that the compose file runs. It receives three flags: `--api-url=https://api.anthropic.com`, `--token-version=1`, and `--output=dir:/data`, which says where the output is written.